**Q: No Kubernetes here, just one host running the Claude Enterprise MCP tunnel under Docker Compose. What do I type to see the client's route to Anthropic?**

Change to the install's deployment directory and run the tunnel client's `doctor` command in its container:

```bash
docker compose exec tunnel-client /tunnel-client doctor --config /etc/tunnel-client/config.yaml
```

The output shows how the tunnel client connects to Anthropic, which tells you whether it uses your network's HTTP forward proxy. Look at the two `relay.anthropic.com` hostnames. The check passes when each has a `path` line that names the forward proxy and an `auth` line that starts with `OK`. Copy the config path as shown, because Helm installs use a different one.